**What leaves the computer with each Claude response**

Once Claude has read a PDF or other file in the Claude Science desktop app, its contents are part of the conversation so far, which is sent to Anthropic each time Claude responds. Prompts, code and command output, connector results, images shown to Claude, and recalled memory facts are included too. The traffic uses TLS and the member's signed-in Claude account. Anthropic keeps these requests under the name model-call logs.